**Claude for nonprofits: an overview**

Claude for nonprofits is Anthropic's offering for mission-driven organizations. It links Claude to three kinds of systems that such organizations depend on: donor management platforms, foundation research databases and collaboration tools. Typical work includes designing and evaluating programs, drafting an AI policy for the organization from templates, visualizing data and producing reports, planning grants and writing to donors, and carrying out research and landscape analysis.

The offering comes through two Claude plans, Team and Enterprise, sold at nonprofit pricing. The lower price does not reduce the choice of models: both plans give access to the same models as the standard Team and Enterprise plans. Teams under 150 have a minimum of 2 seats. Current prices are listed on the nonprofit solutions page.

Claude reaches nonprofit platforms through the Model Context Protocol (MCP), an open standard, and each such link is called a connector. Three connectors serve the nonprofit sector specifically. Benevity opens a database of validated nonprofits, used for discovering causes and for research. Blackbaud connects to Raiser's Edge NXT, which covers donor records, gift history, events and personalized communications. Candid searches nonprofits and foundations and supplies detailed profiles, financials and grant data.

On the question of model training, a nonprofit's account follows the rule for the plan it is on. By default, Anthropic does not use data from Team or Enterprise accounts to train models. The Privacy Center and the Trust Center give further detail.